A complete coordinator definition in Claude Managed Agents (beta) settles four things: who is on the roster, whether self-defined inline agents are allowed, which agents workflow runs use, and what the `system` prompt says about delegating and starting runs. All four go into one Python call to `client.beta.agents.create()`. Below, `reviewer` and `test_writer` were created beforehand; `multiagent_20261001` is unavailable on Amazon Bedrock.

```python
lead = client.beta.agents.create(
    name="Release lead",
    model="claude-opus-5-6",
    system="Send code review to the reviewer and test writing to the test agent. When many files change, start a workflow run to review them in parallel.",
    tools=[{"type": "agent_toolset_20260401",
            "default_config": {"permission_policy": {"type": "auto"}}}],
    multiagent={
        "type": "multiagent_20261001",
        "subagents": {"type": "enabled",
                      "predefined_agents": [reviewer.id,
                                            {"type": "agent", "id": test_writer.id, "version": 4},
                                            {"type": "self"}],
                      "inline_agents": {"type": "disabled"}},
        "workflows": {"type": "enabled", "predefined_agents": [reviewer.id],
                      "inline_agents": {"type": "disabled"}},
    },
)
```